When a Python request combines middleware from the client with middleware added just for that request, the client's own entries lead and the additions follow, so the former wrap the latter. Several additions can be made in one call, and they are passed as separate arguments, unlike the list in `Anthropic(middleware=[first, second])`. In the Anthropic Python SDK, the call with this ordering and argument style is `with_middleware(first, second)`, which returns a copy of the client that should be left unclosed.